**Telling Anthropic that nothing was wrong**

After reading five flagged conversations, the team behind a chemistry-tutoring site concluded that students were only asking about lab safety. The developer's helper function always attaches a category, and he isn't sure what belongs there for a clean result.

Nothing belongs there. He is answering a Safety Case, Anthropic's notice about flagged messages, through the Safety Cases API (beta, part of the Compliance API). Every response needs `determination`, which states the finding for the case as a whole and accepts two values:

- `violation` requires `policy_categories`.
- `no_violation` leaves `policy_categories` out or sends an empty list.

For this case the fields are:

```json
{ "determination": "no_violation", "policy_categories": [] }
```

His helper should attach categories only on the `violation` path. The response closes the Safety Case and can't be changed later, so he sends it once the review is complete.